Grant season at a wildlife charity means budgets in spreadsheets, narratives in Word, and a slide deck for trustees. A volunteer developer has started writing separate file-handling code for each format and also wants Claude to follow the charity's own grant review routine.

The first release of Agent Skills, launched in beta (`skills-2025-10-02`) on October 16, 2025, covered both needs. Skills are folders of instructions, scripts, and resources that Claude loads dynamically. Anthropic-managed Skills came prebuilt for PowerPoint (.pptx), Excel (.xlsx), Word (.docx), and PDF files, which matches the decks, budgets, and narratives. Custom Skills let a team package domain expertise and organizational workflows and upload them through the Skills API at the `/v1/skills` endpoints, which is where the review routine belongs. Skills of either kind required the code execution tool to be enabled.